**Q: Which plans include Claude Cowork? I heard it was Max only. Also, I can't find a Cowork button in my message box, so maybe I don't have it.**

Cowork isn't limited to Max. Claude Cowork is available on five plans: Pro, Max, Ultra, Team, and Enterprise.

A missing button doesn't mean that the feature is missing. Some message boxes show separate **Chat** and **Cowork** options, which is the legacy layout. If you're on one of those five plans and your message box has no such options, chat and Cowork are combined for you. In that case Cowork's cross-device behavior, such as starting on one device and continuing on another, applies to every conversation you have with Claude.